**Retrieving or modifying a single federation rule in the Claude API**

When one workload identity federation rule has to be looked up or modified through the Claude API, the request goes to `/v1/organizations/federation_rules/{federation_rule_id}`, with the rule's ID filling the last segment. It must carry an `org:admin` OAuth access token, since an Admin API key is refused. Modification is sent as a `POST`, the Update Federation Rule endpoint. Lookup is sent as a `GET`, the Get Federation Rule endpoint.